**Seeing what uses up a plan's limits in Claude Code**

A subscriber who wants to know what has been counting against their plan limits over the past day or week can find out inside Claude Code. On Pro, Max, Ultra, Team, and Enterprise plans, an approximate breakdown is built from this machine's own session history, which means work done on claude.ai or on another device doesn't show up. It covers attribution shares, recommendations, and, from v2.1.242, loops. The command that displays it is `/usage`, and the `d` and `w` keys change the window between 24 hours and 7 days.